**Design note: tracking subagent threads with Managed Agents webhooks**

In a multiagent Claude Managed Agents session, a coordinator on the primary thread opens child threads for subagents. A dashboard that shows those threads can be fed by three webhook types, each with a scope that affects the design.

*Opening a row.* `session.thread_created` fires when the coordinator opens a new subagent thread. It also fires when the session's advisor is being consulted, so the dashboard should not count every such event as a new subagent.

*Marking a row as waiting.* `session.thread_idled` applies to child threads only. It means that the subagent is waiting for input, or that it paused because the session reached its budget cap. If the entire session pauses at the cap, a `session.status_idled` webhook fires as well, and the `session.status_idle` event in the session's stream carries `stop_reason: budget_reached`. One exception applies: when another thread is waiting on a tool ask, that ask outranks the cap at the session level. The dashboard therefore cannot assume that a capped child always comes with a session-level `budget_reached` stop reason.

*Closing a row.* `session.thread_terminated` is likewise limited to child threads. A child finishing its work triggers it, and so does archiving the thread.

*Closing the primary thread.* No thread webhook reports this. The primary thread's end shows up as `session.status_terminated`, which fires whether the session completed or ended on an error. The endpoint needs a subscription to that type too, and the dashboard should label it "ended" and not "failed".